Get account voicemails is the one API that separates Zoom's two classic OAuth read scopes for call voicemail. Both scopes list Download a phone voicemail, Get user's voicemails, Get user voicemail details from a call log, and Get voicemail details. As recorded in `classic-scopes.md` in the Zoom plugin of Anthropic's knowledge-work-plugins GitHub repository, the scope with only those four, covering your own voicemail information, is `phone_voicemail:read`, while the five-API scope covering all users' voicemail information is `phone_voicemail:read:admin`.